A screenplay-formatting service copies its upgrade notes from a colleague who moved a project off Claude Opus 4.5. The service itself still runs Claude Opus 4.1, feeds in very long scripts, and lets Claude revise scene files directly. The borrowed notes miss two steps toward Claude Opus 5.6 that apply only to code starting from Claude Opus 4.1.

First, handle the `model_context_window_exceeded` stop reason. Responses carry a `stop_reason` field, so Python SDK code can branch on it:

```python
response = client.messages.create(...)

if response.stop_reason == "model_context_window_exceeded":
    # Handle this stop reason
    pass
```

Second, look at the text editor tool, which the service uses for those scene files. If the integration is on an earlier version of that tool, update it.

These two come on top of the steps shared with Claude Opus 4.5, such as removing prefilled assistant turns and sampling parameters.